Which field tells you who is calling? A developer at a film post-production house has to let the subtitle agent through and keep the others out, and her draft rule matches a claim that every agent in the studio carries.

That rule can't tell agents apart. Her OAuth authorization server receives workload authorization grants, the JWTs that a self-hosted Claude Managed Agents deployment signs and trades for access tokens. The agent in a grant is identified by two claims taken together, `iss` and `agent_id`. The pair must name an agent that the deployment's operator listed for her.

So she asks the operator for the list and looks up both claims against it on each request. A claim that agents share is unsuitable, and so is `sub`, because it can change. The check is needed because the deployment's users create agents themselves.